**Q: I deleted a credential from our Claude Tag Bundle, so the secret is dead now and nobody can use it against that service, correct?**

No. Deleting the credential does not revoke the secret at the service, so revoking it is a separate step you take there. Delete Bundle Credential in Anthropic's beta Organization API removes the credential from the Bundle along with the access to hosts that it gave:

```
DELETE /v1/organizations/claude_tag/bundles/{bundle_id}/credentials/{credential_id}
```

Claude Tag stops sending the credential within about a minute, so the cutoff may not be instant. The deletion also cannot be undone.